Two teammates at an events startup plan to send the same Zoom integration question on different days. Their lead, Aisha, asks whether both can count on being pointed to the same specialist, since she wants to write regression tests with fixed expected results.

The `zoom-general` routing reference in the partner-built Zoom plugin (anthropics/knowledge-work-plugins) lists this among its expectations: "Routing should be deterministic for the same normalized prompt." An identical normalized prompt should produce an identical routing decision. The reference's example router lowercases the query and then matches it against fixed keyword lists:

```ts
const hasAny = (q: string, words: string[]): boolean => words.some((w) => q.includes(w));
// in detectSignals:
const q = rawQuery.toLowerCase();
```

The primary skill is then chosen through an ordered series of checks. In that example, "Zoom Phone setup" and "zoom phone setup" both route to `phone`, so Aisha can record one expected decision per prompt.